Control Plane workloads reach AWS, GCP, and Azure through the cloud accounts that the user has registered, and they do so without stored keys, according to the plugin's Claude marketplace listing. The Control Plane plugin also lets the user install services from the Template Catalog and export the setup to Terraform.